**`subagents.predefined_agents` and `workflows.predefined_agents`: 20 apiece**

These two lists in Claude Managed Agents (beta) are counted separately. `subagents.predefined_agents` holds up to 20 unique agents that the lead can delegate to, and `workflows.predefined_agents` holds up to 20 that a workflow can use. The cap concerns distinct agents in a list, so the lead can still call multiple copies of one subagent, as far as the session's thread limit allows. Both lists are configured in a `multiagent` block of type `multiagent_20261001`, which is not available on Amazon Bedrock.